While prototyping a recipe-planning assistant, a developer copies a cURL command from the guides for Anthropic's hosted Managed Agents service. He expects it to reach his team's self-hosted Claude Managed Agents server, but the request never arrives there.

The address is the cause. The cURL examples in the hosted guides name `https://api.anthropic.com`, so he must replace that address with `$ANTHROPIC_BASE_URL` before running one.

The SDK and `ant` CLI examples need no address edit. They read the server address from `ANTHROPIC_BASE_URL` and the key from `ANTHROPIC_API_KEY`, so they call his server when run in a terminal where both are set. For the quickstart stack, he runs this from the directory that holds `.env`:

```bash
export ANTHROPIC_BASE_URL=http://127.0.0.1:8400
export ANTHROPIC_API_KEY=$(grep '^CMA_SERVER__API_KEY=' .env | cut -d= -f2)
```

The key is the server API key, not a Claude API key.